**The $100,000 in grants in the Kindora story came from the finished Kindora product, didn't it?**

No, it came from a prototype that predated the product. Justin Steele, who later co-founded Kindora, used Claude Sonnet to write the code for a Python prototype. It eliminated 90% of 3,000 funder matches as poor fits and narrowed the list to about 75 worth pursuing. Steele and his wife Sally, co-founder of their nonprofit Outdoorithm Collective, applied to every one. They landed eight grants totaling $100,000 in the first year, most through cold outreach, and the money funded trips that families were already waiting for. Anthropic's case study says Kindora grew out of that prospecting approach.